**Printing a subagent's text as it is generated**

To show a Claude Managed Agents subagent's words live and stop once its turn is over, read that subagent's own thread stream and ask for message deltas. Each `event_delta` brings a fragment of preview text, delivered best-effort. The end of the turn is marked by `session.thread_status_idle`, and `session.thread_status_terminated` should end the loop as well. The Python method, in `anthropic>=0.118.0` under the beta header shown, is `client.beta.sessions.threads.events.stream`:

```python
def watch_child(client, session_id, thread_id):
    with client.beta.sessions.threads.events.stream(
        thread_id,
        session_id=session_id,
        event_deltas=["agent.message"],
        betas=["managed-agents-2026-04-01"],
    ) as thread_stream:
        for ev in thread_stream:
            if ev.type in ("session.thread_status_idle", "session.thread_status_terminated"):
                break
            if ev.type == "event_delta":
                print(ev.delta.content.text, end="")
```